**Why Connectors in new chats can change from inside a chat**

You may notice that **Connectors in new chats**, the Claude setting for when connector tools load, shows a different value even though you never opened **Settings > Capabilities**. A selection made within a single conversation can explain it. When the conversation is outside a project, the loading option picked there is carried over to that setting as well as governing the conversation. Inside a project, the carryover can also happen. The in-chat control responsible is **Tool access**.